**How can I try out my request hook without starting the Agent Proxy on it?**

Feed it a sample request by hand. Do this after you've installed and read the hook, and before the self-hosted Agent Proxy starts with it. A request hook reads an HTTP/1.1 request on standard input, so a pipe is enough. Run the command as the proxy's account, with the two `CLAUDE_AGENT_PROXY_*` environment variables set:

```sh
printf '%s\r\n' 'GET https://git.example.com:443/ HTTP/1.1' 'Host: git.example.com' '' | env -i PATH=/usr/local/bin:/usr/bin:/bin CLAUDE_AGENT_PROXY_REQUEST_ID=0 CLAUDE_AGENT_PROXY_BODY_TRUNCATED=0 <hooks folder>/request
```

Replace `<hooks folder>` with the path of the folder where you installed the hook. Run `echo $?` immediately afterward to see the exit code.